**How a Claude cost search can discard the wrong configurations**

Wrong pruning happens when a higher Claude tier fails to beat a lower one at the same effort. No measured pair has shown this, yet the search depends on it so heavily that the plan must state it explicitly as the load-bearing assumption, and the registered confirm partly serves to catch a failure. A companion pattern, more effort costing more within one tier, showed up in all rows of the two programs measured. Together these are the regularities that make the model × effort staircase walk work.